A colleague told Beatriz to "just click the trash can" to get rid of a Claude Code plugin in VS Code. She opened the list, and the plugin's row shows three dots where she expected that icon.

Both views exist, because the way to uninstall in the Claude Code VS Code extension depends on the **New Look** setting. After typing `/plugins` in the prompt box to open the plugins dialog, she looks at the plugin's row:

* With **New Look** on, she selects **More actions > Uninstall** on the row. **More actions** is the three-dots button.
* With **New Look** off, she clicks the trash icon on the row.

Either action uninstalls the plugin from the install scope shown on its row, so Beatriz checks that scope first.